Andrei, a backend developer working in Python, keeps a global variable holding the last conversation's identifier and threads it through every call so his agent remembers the previous step. The plumbing is spreading across his code.

`ClaudeSDKClient` in the Python Claude Agent SDK removes it by managing session IDs internally. Every `client.query()` on the same client instance continues the same session automatically, so later prompts have the full context of earlier ones with no `resume` option and no ID. After each query, `client.receive_response()` iterates over the messages belonging to that current query:

```python
await client.query("Analyze the auth module")
async for message in client.receive_response():
    print(message)

await client.query("Now refactor it to use JWT")
async for message in client.receive_response():
    print(message)
```

The shared context depends on both calls going through one client instance, which suits multi-turn conversations within a single process.